Jun's Model Context Protocol (MCP) client signs in to one customer's HTTP server without trouble, yet with another it never finds the details needed to request a token. Jun implemented only OAuth 2.0 Authorization Server Metadata (RFC 8414), and the second customer's authorization server publishes only OpenID Connect Discovery 1.0.

The fault lies with the client. The MCP authorization specification, version 2026-07-28, sets different duties for the two sides. An authorization server, which issues access tokens, MUST provide at least one of two discovery mechanisms: RFC 8414 metadata or OpenID Connect Discovery 1.0. Offering just one is compliant, so the second customer has done nothing wrong. MCP clients MUST support both mechanisms to obtain the information required to interact with the authorization server.

Jun's fix is to add OpenID Connect Discovery 1.0 alongside the existing RFC 8414 support.